Among the things to inspect on a bot's github.com pull request that got no automatic start is its auto-merge state. It belongs on the checklist alongside other causes, such as no check failing within the 24 hours after the pull request was last opened, reopened, marked ready for review, or pushed to. Having auto-merge turned on is a recognized reason that Claude Code's PR Steward didn't start by itself there.